**Stopping a diagnostic line about a gateway's model name**

A fintech startup routes Claude Code through an LLM gateway that gives models its own names. Amara, a backend developer there, uses the gateway's name `team-opus`, which stands for Opus 4.7, and she keeps seeing the diagnostic line `[claude-code:unrecognized_model]` for that ID.

Claude Code's `modelOverrides` setting stops the line. The setting maps Anthropic model IDs (the keys) to the strings that Claude Code sends to the provider (the values). To stop the diagnostic for an ID such as a gateway alias, Amara adds an entry in her settings file that has the ID as its value:

```json
{
  "modelOverrides": {
    "claude-opus-4-7": "team-opus"
  }
}
```

The direction matters. The gateway alias goes on the value side, because keys must be Anthropic model IDs and Claude Code ignores unknown keys.